`NameError` is all that a wedding-planning app prints when its new Ruby initializer runs. The developer, who wants Claude to draft vendor emails using the company's AWS account, typed `Anthropic::AwsClient.new`.

The class name is the problem. For Claude Platform on AWS, the Anthropic-operated route to Claude through AWS infrastructure, the Ruby client spells `AWS` in capitals: `Anthropic::AWSClient`. The form `AwsClient` raises a `NameError`. Two gems are installed together:

```bash
gem install anthropic aws-sdk-core
```

The region and workspace ID can be given as arguments:

```ruby
client = Anthropic::AWSClient.new(aws_region: "...", workspace_id: "...")
```

Alternatively, with `AWS_REGION` and `ANTHROPIC_AWS_WORKSPACE_ID` in the environment, no arguments are needed:

```ruby
client = Anthropic::AWSClient.new
```

One of the two routes has to supply both values, because neither has a default fallback. The workspace ID routes requests to the app's Claude workspace.